C# support for Agent Skills, for Claude Sonnet 4.5 and for context management features dates back to 2025-10-27 in the Anthropic C# SDK. On that date the SDK also gained the model identifier `claude-opus-4-1-20250805`, while older models that had been deprecated were taken out. Each of these changes was listed under version 0.1.0.